Sophie is a researcher who uses Claude Code in fullscreen mode to clean survey data, usually with one hand on the mouse as she scrolls through results. Whenever a sandboxed command needed her approval, she had to move to the keyboard and find the right keys for her answer.

Claude Code 2.1.354, released December 21, 2026, improved sandbox permission prompts in fullscreen mode. These are the prompts that ask whether to allow something the sandbox blocked. After the change, you can click a choice to answer, as well as press its keys.

When the next prompt appears, Sophie clicks the choice she wants. The keys remain available whenever her hands are already on the keyboard. The improvement was made for fullscreen mode, so she stays in that mode to answer by clicking.